**Q: Where's the repo for MCP interceptors?**

It's `modelcontextprotocol/experimental-ext-interceptors` on GitHub, at https://github.com/modelcontextprotocol/experimental-ext-interceptors. The MCP Interceptors Working Group lists it as its experimental extension repository. Interceptors are a proposed Model Context Protocol (MCP) primitive with two types: validators, which inspect an operation and return pass or fail, and mutators, which transform context payloads. Take the word "experimental" in the name seriously, because the group's charter of 2026-04-21 showed the underlying proposal, SEP-1763, as a Draft. For the motivation behind the work, read SEP-1763 itself, which is issue 1763 in the `modelcontextprotocol/modelcontextprotocol` repository.